An engineer at a language-tutoring startup is writing a script that lists which automated jobs can reach Claude. She wonders what credential the script needs, and whether tying it to the "tutoring-prod" workspace would confine it there.

For Workload Identity Federation (WIF) management through the Claude Admin API, the credential is an OAuth bearer token that carries the `org:admin` scope. Every request that creates or manages service accounts, federation issuers or federation rules authenticates this way. Anthropic grants `org:admin` only to users and service accounts that hold the admin role, so the identity behind her script must be an admin.

A workspace would not confine it. The `org:admin` scope gives access to the entire organization, and these endpoints ignore any workspace binding. She should treat the token as organization-wide, whichever workspace her application normally uses.